**The Fireflies Connector for Claude**

Fireflies is one of the connectors listed in the Claude marketplace. Its listing gives it two purposes. Claude can search, summarize and act on a user's Fireflies meetings, and it can send Fred, the Fireflies AI assistant, to work across every call.

The meetings that reach Claude come from Zoom, Google Meet, Microsoft Teams and more. The connector supplies full transcripts marked with speakers and timestamps, AI summaries, action items, soundbites and meeting analytics. Coverage is not limited to finished calls, because meetings still in progress are included as well.

Finding something inside this material can start from four angles: a keyword, a person, a date or a channel. Once a passage is located, Claude can return the exact quote together with the moment it was said.

The connector also allows changes. Claude can share a meeting or remove someone's access to it, move it to a channel, and change its privacy or its title. It can clip a soundbite from a call, and it can bring in a transcript that came from another app.

Two limits apply to all of this. Claude operates under the user's existing Fireflies permissions, so it sees only the meetings that the user can already access. In addition, some of the connector's tools depend on which Fireflies plan the user has.